A real-estate listing chatbot runs an experiment that picks one of two Claude models at random for every message. Since the experiment began, `usage.cache_read_input_tokens`, the count of tokens read from the prompt cache, often drops to zero in the middle of a chat.

Cache diagnostics on the Claude API identifies the cause. With each request carrying `diagnostics.previous_message_id` set to the last response's `id`, the affected turns return a `cache_miss_reason` of type `model_changed`. That type means the `model` value differs from the previous request. An A/B test is one common source, and a router or a fallback that selects another model has the same effect.

The prompt cache is per-model, so a prefix cached under `claude-opus-5-6` does not serve a turn sent to `claude-sonnet-5-6`. The chatbot should hold the model constant within a cached conversation, for example by assigning the experiment group once when the chat starts.